**I assumed that GET `/v1/files/{file_id}` in the Claude API beta downloads the file. Is that right?**

No. That request is Get File Metadata. To download the file itself, add `/content` to the path and call Download File. The Claude API beta has five file endpoints in total:

```
POST   /v1/files                      Upload File
GET    /v1/files                      List Files
GET    /v1/files/{file_id}            Get File Metadata
GET    /v1/files/{file_id}/content    Download File
DELETE /v1/files/{file_id}            Delete File
```

Uploading and listing share the collection path `/v1/files` and differ only by method. Reading metadata and deleting share the single-file path `/v1/files/{file_id}`, where GET reads the metadata and DELETE removes the file.